`RULES.md` in tinyshop, a sample shop service kept in the `pr_review` example data of Anthropic's claude-cookbooks repository, sorts its 35 rules under nine headings. In order, they are "Who may do what", "Orders", "Money", "Stock", "Shipping", "Messages", "Reports and files", "API" and "The web page". The numbering runs straight through from 1 to 35 and does not restart under each heading.